Every time an organization's Access Transparency log on Claude Platform gains entries, Anthropic publishes a brief signed text that commits to the whole history. The text gives the Merkle root hash covering all leaves (the logged events), the size the log has reached, and the origin string that identifies the log. One or more of the log's signing keys sign it. In this beta transparency log, the document is called a checkpoint.